`/first-week-plan`, the example Claude skill in Claude Academy's HR tutorial, builds a new hire's plan from three sources: the team's onboarding template, the hiring manager's notes, and the leave addendum for the hire's location. A skill is a saved set of instructions for one task. In the example these files sit in a People team project, which holds the files and instructions that each chat started there uses. Before running the skill for the next hire, the team replaces the manager's notes in that project.